**What sort of behavior earns a "high-risk" session?**

*We're putting a support agent on self-hosted Claude Managed Agents, and it will read tickets written by outsiders. I'm curious what risk detection would react to, and what we'd be expected to change.*

A case close to yours: a support triage agent reads a ticket that has instructions hidden inside it, and the agent follows them. Risk detection flags that as a high-risk session. The fix in that case is to turn off the tools that the agent doesn't need. An administrator can make the change through **Open agent** or send the prompt under **Fix with Claude Code** to Claude Code. Other findings carry their own recommendation under **What to do**, so read it each time.